# Cross-Origin Isolation in Zoom Meeting SDK Web Apps

The partner-built Zoom plugin for Claude helps with planning, building and debugging Zoom integrations. It is kept in the anthropics/knowledge-work-plugins repository on GitHub, and its Meeting SDK material includes a short reference titled "Web: SharedArrayBuffer and Gallery View". The reference makes one central claim: many Meeting SDK Web issues that mention gallery view or performance are caused by missing cross-origin isolation. Cross-origin isolation is a state that the browser reports through the value `crossOriginIsolated`, and features that depend on SharedArrayBuffer (SAB) need that value to be true.

## How the problem appears

The reference names three symptoms of missing isolation. Two are messages with recognizable wording: "SharedArrayBuffer is not defined" and "Your browser doesn't support gallery view". The third is performance degradation on certain machines or browsers. Neither message mentions headers or isolation, so the reference supplies the link between what a developer sees and the likely cause.

## How it is corrected

The first remedy concerns how the app is served. The app should be delivered with the required COOP/COEP headers, which are the response headers that allow `crossOriginIsolated` to become true.

The second remedy concerns where the app runs. According to the reference, certain contexts break isolation, and it gives some iframes and proxies as examples. Its advice is to avoid embedding a Meeting SDK Web app in those contexts. The wording is "some iframes/proxies", so the warning covers the ones that break isolation and does not extend to every iframe or proxy.